A patient who shares health records with Claude may later want to check which permissions are in place, narrow them, or withdraw them completely. Each of those actions is possible at any moment with the HealthEx connector, which US users on Pro, Max, and Ultra plans can enable. Nothing is fetched until a request calls for it, and every access depends on explicit consent scoped to the task. This design is HealthEx's privacy-first, minimum-necessary access model.